After a deployment, a team's regular review shows that fewer Claude API requests are hitting the prompt cache than before. They could compare payloads by hand, checking marker positions and cached text one item at a time. The API can do much of that work itself by comparing one request with the next and reporting the part of the prompt that diverged. The feature that provides this report is cache diagnostics, and its findings help the team adjust their caching strategy.